Claude Sonnet 4.6 is the only Sonnet model, and Claude Haiku 4.5 the only Haiku model, that supports token counting on Amazon Bedrock (bedrock-runtime). They join Claude Opus 4.6 and Claude Opus 4.5 to make a list of four. For these models, token counting estimates the input tokens of a Messages API request ahead of sending, and on this platform it works through Amazon Bedrock's `CountTokens` API.